The ThunderPhone connector lets Claude place outbound calls and run calling campaigns on the ThunderPhone voice AI platform, and a campaign can be paused or stopped. One condition applies, according to ThunderPhone's listing in the Claude marketplace: "Outbound calling requires consent from the people you call."